Sign-in tokens run out, and the Anthropic Ruby SDK does nothing to extend them. If you authenticated with `ant auth login`, Claude API requests from Ruby start failing with an authentication error as soon as the stored access token expires. The renewal has to come from outside the SDK, through a shell command that replaces and saves the token if it is expired or will expire within 2 minutes:

```bash
ant auth print-credentials --access-token > /dev/null
```

Keep the trailing `> /dev/null`. It is there so that the token stays out of your terminal and your logs.